**What did Claude change for JPMorganChase's Commercial and Investment Bank?**

According to Anthropic's November 9, 2026 article about the firm's expansion of Claude Code, work in the Commercial and Investment Bank was moving into production faster. Anthropic added that JPMorganChase redeployed the capacity this freed up against its business priorities. The statement came in the same announcement that described the firm rolling Claude out to more employees beyond its engineers.